**`xhigh` and `max` effort on long deliverables with Claude Fable 5.1**

The `xhigh` and `max` effort levels can make Claude Fable 5.1 think for longer before its reply begins, with `max` showing the effect most. If one request calls for a long deliverable, for example rewriting a lengthy document in full, the model might compose much of it during thinking and then produce it again in the reply. The consequences are a longer wait and a higher output token count.